**Signed in, but the browser logins are missing**

Hannah starts Claude Desktop on her Mac, where the keychain couldn't be opened. She gets signed in, but the built-in browser has none of her saved sign-ins, and a remote session over SSH ended.

Claude Desktop v20.12914.0 (2026-12-31) changed sign-in for third-party (3P) deployments where a Mac's keychain or Windows' secure storage can't be opened. Sign-in works until the user quits Claude. Until then, some features don't work, work over SSH can end, and the built-in browser lacks its saved sign-ins.

Because Hannah is on a Mac, she should try Restart Claude first, since the keychain may then open. If she carries on without the keychain, her sign-in lasts only until she quits the app.